**The "Claude with Amazon Bedrock" course and its RAG module**

Claude Academy, at academy.claude.com, hosts a course named "Claude with Amazon Bedrock". After a course introduction that includes an overview of Claude models, it moves through eight subject modules in this order: working with the API, prompt evaluations, prompt engineering, tool use, Retrieval Augmented Generation, features of Claude, Model Context Protocol and agents.

Eight quizzes are spread across the course. Seven of them close the first seven subject modules, and the eighth is the final assessment quiz, which follows the Agents module. The course also offers a completion badge.

Retrieval Augmented Generation, abbreviated RAG, is the fifth subject module. It opens with a lesson introducing the topic and continues with text chunking strategies and text embeddings. Two lessons then deal with the whole process: "The full RAG flow" and "Implementing the RAG flow". The second half of the module turns to BM25 lexical search, a multi-search RAG pipeline, reranking results and contextual retrieval.

The module ends with the "Quiz on Retrieval Augmented Generation", which is quiz 5 of 8 and is listed at 4 minutes. A learner who follows the course in order reaches it directly after the "Contextual retrieval" lesson, and the lesson that comes next is "Extended thinking", the first one in the "Features of Claude" module.